The morning after a large staff onboarding, a pharmacy-supply wholesaler's dashboard shows exactly 5,000 new Claude events, none from the last several hours. Its job makes one request per run, saves its position and reports success.

That single Compliance API Activity Feed response was only the first page. With `before_id` set to a saved cursor, each page is adjacent to that cursor, and reading proceeds toward the present one page at a time. When `has_more` is `true`, the unfetched pages are the newer ones, lying between this response's `first_id` and now. They stay unread until the loop finishes or the job runs again.

The job should keep requesting, passing each page's `first_id` as the next `before_id`, until `has_more` is `false`. Only at that point should it persist the cursor and mark the dashboard as current.